**Q: I keep reference docs in a shared folder. Can Claude Code read them under the read block without the folder becoming a full working directory?**

Yes, with `permissions.blockReadsExemptPaths`, available in Claude Code v2.1.315 or later. It lists folders or files that are exempt from the `permissions.blockReadsOutsideWorkingDirectories` block, which otherwise makes Claude's file tools refuse reads outside your working directories. Listed paths don't become working directories. When the file tools read one, your ordinary permission rules and permission mode decide what happens.

The exemption has no bearing on what a sandboxed command can read. It is also a Host only key, so it works only through the `--settings` flag, the Agent SDK's `settings` option, or the SDK's `applyFlagSettings()` method.